**`redirectPort` in `inferenceGatewayOidc`**

`redirectPort` is an integer in the Claude Desktop on 3P `inferenceGatewayOidc` object (deprecated, still working) that fixes the loopback port for the sign-in redirect. Unset, the app picks a free port each time. Leave it unset for Entra ID, which accepts any loopback port. Set it for an identity provider that requires an exact port match, such as Okta, and register `http://127.0.0.1:<port>/callback` there, or `http://localhost:<port>/callback` if `redirectHost` is `localhost`. The port below is only an example.

```json
"redirectPort": 8400
```